**Architecture review minutes: credentials for a recipe assistant built on Claude**

*Item 1: principle.* The group agreed to pick each Claude API credential by where the code runs, component by component.

*Item 2: the iPhone and Mac apps.* Lena proposed App Attest, the method meant for iOS and macOS apps. Asked what it can reach, she said the app receives a short-lived token covering Messages and token counting in one workspace. Both apps only send messages and count tokens. Approved.

*Item 3: the CI evaluation job.* The CI system has an identity provider, so Workload Identity Federation fits. Omar asked whose name the calls would carry. They act as a service account, meaning a named identity in the organization that isn't a person. By contrast, engineers testing on their own computers use CLI sign-in, and those calls act as the engineer.

*Item 4: the old batch server.* It has no identity provider, which makes it a case for a Developer API key. The same would hold for any tool that asks for a key.

*Item 5: the partner deployment on Amazon Bedrock.* Code that goes through a cloud platform uses that platform's credentials, not the four Claude Console methods. The partner's code uses the `AnthropicBedrock` SDK client, which falls under `bedrock-runtime` along with `InvokeModel` and `Converse`. Omar noted that `bedrock-mantle` is the one for the Messages API at `/anthropic/v1/messages`. The same platform-credentials rule would apply to Claude Platform on AWS, Claude Models on Google Cloud, and Claude in Microsoft Foundry.